**Decision guide: workflow or batch runner for clinical-note-extract**

The clinical-note-extract skill, part of Anthropic's experimental and not clinically validated Claude for Healthcare plugin, extracts schema-defined fields from clinical notes. The number of notes decides how to run it.

**Up to a few dozen notes per call: the workflow.** Note text rides inline in the workflow's `args`, so the limit is how much text the orchestrator can emit. Each note goes to its own `note-extract-worker` subagent, which has `tools: []`, follows the 7 hard rules in `references/rules.md` and reads its single note in a clean context.

**A larger corpus: the runner.** It takes a notes directory, a schema file and an optional output file:

```
bun <skill-dir>/scripts/batch.ts <notes-dir> <schema.json> [out.jsonl]
NE_CONCURRENCY=12 NE_MODEL=sonnet bun .../batch.ts ./notes ./schema.json records.jsonl
```

The second line shows the environment variables `NE_CONCURRENCY` and `NE_MODEL` configuring a run.

**Security does not decide the choice.** In the workflow, untrusted note text structurally cannot reach write or network tools because the worker has none. The runner keeps the same posture: trusted code, not steered by a model, reads the files, and one tool-disabled process is spawned per note. What the runner removes is the orchestrator-context ceiling.

**Estimating validation cost.** Validation makes one connector call per distinct code, not per occurrence, so a code repeated across many notes is looked up once.

**Handling output.** `records.json` carries any PHI (protected health information) found in the notes. The skill's README treats the run directory under `~/.claude/data/healthcare/clinical-note-extract/` as local working state, to be kept off shared storage unless explicitly instructed and deleted once the run finishes.